To attribute a day of Claude Code activity to an individual developer, look for their email address. The Claude API's beta usage report at `GET /v1/organizations/usage_report/claude_code` identifies human users that way, as in `{"email_address": "user@example.com", "type": "user_actor"}`. Check `type` first, because records for API keys carry `"api_actor"` and an `api_key_name` in place of an email. In each record of the response's `data` array, this identifying object is the `actor` field.